**`while True:` as the tool loop for Claude with thinking (Python SDK)**

The `while True:` block repeats four steps. It sends the Claude API request through `send()`, a wrapper around `client.messages.create`. It stores the assistant content with thinking blocks intact. It exits when the stop reason is anything but `tool_use`. Otherwise it answers each tool call, here from a `RECORDS` dictionary, in one user message. Editing or rebuilding the thinking blocks brings a 400 error.

```python
while True:
    response = send()
    messages.append({"role": "assistant", "content": response.content})
    if response.stop_reason != "tool_use":
        break
    results = [
        {
            "type": "tool_result",
            "tool_use_id": block.id,
            "content": RECORDS.get(str(block.input["id"]), "Not found"),
        }
        for block in response.content
        if block.type == "tool_use"
    ]
    messages.append({"role": "user", "content": results})
```